**Header values in the Archive Agent example**

`anthropic-version: 2026-10-21` and `anthropic-beta: managed-agents-2026-04-01` are the two Anthropic headers sent by the example request for Archive Agent, the beta endpoint that archives a Claude Managed Agents agent on Amazon Bedrock. In curl they appear as:

```bash
-H 'anthropic-version: 2026-10-21' \
-H 'anthropic-beta: managed-agents-2026-04-01' \
```

The two dates are different: the version value is `2026-10-21`, and the beta value ends in `2026-04-01`. The endpoint lists both headers as optional.